Priya builds internal tools for a software vendor, and she has already created three separate agents: one researches prospects, one picks case studies, and one prices deals. Her own script currently passes results between them by hand.

Claude Managed Agents (beta) lets one agent do that sequencing. A coordinator is an agent created with a `multiagent` field whose `"type"` is `"coordinator"` and whose `"agents"` roster lists the IDs of specialists created earlier. In the Anthropic Python SDK:

```python
coordinator = client.beta.agents.create(
    name="Proposal Writer",
    model="claude-opus-5",
    system="You assemble tailored sales proposals.",
    tools=[{"type": "agent_toolset_20260401"}],
    multiagent={
        "type": "coordinator",
        "agents": [
            prospect_researcher,
            case_study_picker,
            pricing_modeler,
            {"type": "advisor", "model": "claude-opus-5"},
        ],
    },
    betas=["managed-agents-2026-04-01"],
)
```

The first three entries are variables holding agent IDs returned by earlier `client.beta.agents.create` calls. The last entry is an advisor, a model the coordinator can consult mid-turn.